"Goldfish to colleague in 45 minutes" is how one Code with Claude 2026 workshop summarizes its path. The goldfish is an amnesiac agent, and the route away from it passes first through a live store, labelled CMA Memory, and then through Dreaming, the step that consolidates past transcripts. That arc of problem, CMA Memory and Dreaming belongs to Anthropic's "Agents that remember" workshop in the anthropics/cwc-workshops repository.